**When Claude pauses or changes models mid-conversation in Claude Science**

Seeing Claude change to a different model, or pause partway through a Claude Science (beta) conversation, can mean that a message was flagged. To learn what sorts of requests get flagged and what follows, go to the Claude Help Center at support.claude.com. The explanation is split by model family, with separate articles for Opus, Sonnet, and Fable models, each titled "Why Claude switched models in your conversation with" followed by the family.